A high school teacher wants Claude in her lesson plans, her gradebook, and her class slides, and she assumes that means finding a separate add-on for each Google app.

One install of Claude for Google Workspace covers Docs, Sheets, and Slides; there are not three extensions. It adds a Claude sidebar, is in beta for Pro, Max, Ultra, Team, and Enterprise plans, and needs a Google account that is allowed to install Marketplace apps.

To install it for herself:

1. Open the Claude listing in the Google Workspace Marketplace.
2. Click "Install," choose the Google account she uses for Docs, Sheets, and Slides, and click "Continue."
3. Review the permissions and click "Allow."
4. Reload any files that are already open.

After the reload, Claude appears under the Extensions menu in all three apps.